A firm-wide trend is distinct from what changed for one household, so the two land in different parts of an advisor's prep document. Trending topics, sentiment and referral opportunities across the firm belong under Talking Points, never under Since We Last Met. A result tied to the particular client is a Relationship Signal. This routing applies only if the meeting-intelligence connector, such as Zocks, offers an insights tool, and it is specified in the `/pre-meeting` skill of Anthropic's Claude for Financial Advisors plugin.